`authorization_token` sits next to `type`, `url` and `name` in an MCP connector server definition and holds the OAuth access token for that Model Context Protocol (MCP) server. The MCP connector is a beta feature of the Claude Messages API.

```json
{
  "mcp_servers": [
    {
      "type": "url",
      "url": "https://example-server.modelcontextprotocol.io/sse",
      "name": "authenticated-server",
      "authorization_token": "YOUR_ACCESS_TOKEN_HERE"
    }
  ]
}
```

Obtain the token before calling the API, and refresh it as needed. The Authorization section of the MCP specification (2025-11-25) explains the OAuth flow in detail.